**Q: We reach Claude through a cloud platform. I assumed user profiles work identically everywhere, so can I start creating them and sort out the details afterward?**

Sort out the details first. A user profile is the per-customer record that lets Anthropic attribute Claude API traffic to one of your end customers. When your access to Claude runs through a cloud platform, two things are decided by that platform: which organization holds your user profiles, and how the user profile IDs get sent on your requests. Look up both for your platform in Anthropic's guidance on using user profiles on a cloud platform, and do it before you create your first user profile.